`basic_summarize`, `guided_legal_summary` and `summarize_long_document` are the three summarization prompts tested in the Claude Cookbook guide "Summarization with Claude" (August 7, 2024). They are defined in `prompts.py` and compared with Promptfoo, an open source LLM evaluation toolkit. The guide's Python analysis lists them by name and pairs each one with every model in the run:

```python
prompts = ["basic_summarize", "guided_legal_summary", "summarize_long_document"]
```